A 3D printing troubleshooter wants Claude to work harder when a print fails in a strange way, without losing the cheap reuse of a long diagnostic chat. The developer also wonders whether writing out the standard setting explicitly would disturb anything.

Changing `output_config.effort` on the Claude Messages API can invalidate the prompt cache, the stored prefix that later requests read at lower cost. Two cases are safe. First, setting effort explicitly to the model's default is equivalent to omitting it, so spelling out the default invalidates nothing.

Second, on models that support per-message effort, the change can travel in a `role: "system"` message placed inside `messages`, and the cached prefix stays intact. This route works only on models with that support. Otherwise, a change to a different effort value can invalidate message blocks and, on some models, the tool and system caches too.